`ANTHROPIC_AWS_WORKSPACE_ID` is the environment variable that sets the workspace for Claude Platform on AWS in the Anthropic Go SDK, where support is available in beta. The alternative is `WorkspaceID` on the `anthropicaws.ClientConfig` that is handed to `anthropicaws.NewClient(ctx, cfg)`. The `anthropicaws` prefix is an import alias, chosen so that the package doesn't collide with `github.com/aws/aws-sdk-go-v2/aws` when a file imports both.

```go
import anthropicaws "github.com/anthropics/anthropic-sdk-go/v2/aws"
```